**`/reload-plugins` in Claude Code**

`/reload-plugins` is the command that applies changes made in the `/plugin` menu, and Claude Code runs it automatically when the menu closes. Any prompt cache cost appears on the first turn after the change takes effect. If reloading would trigger a full re-read of the conversation, meaning the history gets reprocessed instead of read from the cache, Claude Code shows a warning and leaves the reload unapplied. Adding `--force` overrides that pause:

```
/reload-plugins --force
```